A solo practitioner pays for no legal data subscriptions and asks whether automated regulatory monitoring is any use to him without them.

The `reg-feed-watcher` skill in the regulatory-legal plugin of anthropics/claude-for-legal organizes its inputs into three feed tiers, and the first is free:

- **Tier 1, free feeds:** the Federal Register API and direct regulator RSS. Every installation has this tier, and it is always active.
- **Tier 2, paid feeds:** a paid regulatory feed MCP and the CourtListener MCP, each queried for updates since the last check date and filtered to watchlist regulators.
- **Tier 3, manual entry:** regulatory text or a summary that the user pastes in.

Tiers 2 and 3 are additive: used if configured and skipped if not. His installation still pulls Tier 1 for each regulator on his watchlist.